**Limiting what a leaked sandbox credential can do**

An agent that runs arbitrary bash can read any credential placed in its sandbox. To keep a leak from reaching other sessions, the sandbox should hold only something scoped to its own session. A work item's per-session `secret` fits: it contains a sessions token valid for that one session, which cannot be used to claim another session's work. The Modal demo in Anthropic's `anthropics/claude-quickstarts` repository passes only this secret into each Modal Sandbox, while the environment key remains in the webhook function.